**How does the cash-flow-snapshot skill keep paid QuickBooks invoices out of projected inflows?**

It filters them out before doing any inflow math. The skill, part of Anthropic's Small Business plugin, tells Claude to keep only the accounts receivable (AR) rows that meet this condition:

```
balance_due > 0
```

A fallback covers the case where the connector doesn't expose `balance_due`. Claude is then told to subtract known PayPal/Stripe settlements from the invoice total before including that invoice. The rule exists because, according to the skill's gotchas file, QuickBooks aging exports sometimes contain USD 0-balance invoices, and including fully paid invoices inflates inflow projections.